**Q: As far as I know, Notification hooks only fire for permission prompts in the interactive terminal, not through the SDK. Is that still true?**

Not since version 0.3.233 of the Claude Agent SDK for TypeScript. That release made Notification hooks fire for pending permission prompts on the SDK path, matching the behavior of the interactive REPL.

If you want a hook to run when an SDK session is waiting on a permission prompt, a Notification hook does this on 0.3.233 and later. It also means that Notification hooks you already had in place started running for pending permission prompts in SDK sessions after the upgrade, so check that they handle that case sensibly.